Roofing crews lose a day when rain arrives, so a contractor's Ruby app asks Claude for the forecast at a job site. The dispatcher reads that first answer and then often names a second site to check in the same conversation.

The tool runner in the Anthropic Ruby SDK (beta), which runs tools and manages the conversation, can be advanced one turn at a time. `next_message` performs a single step, and the assistant message and tool result are already in `runner.params[:messages]` when it returns. `GetWeather` below is the app's own tool.

```ruby
runner = client.beta.messages.tool_runner(
  model: Anthropic::Model::CLAUDE_OPUS_5_6,
  max_tokens: 1024,
  max_iterations: 10,
  tools: [GetWeather.new],
  messages: [{role: "user", content: "What's the weather in San Francisco?"}]
)

message = runner.next_message
puts message.content

runner.feed_messages({role: "user", content: "Also check Boston."})
runner.params.update(max_tokens: 2048)
runner.run_until_finished
```

`feed_messages` adds the follow-up and takes a splat, not an array. `params.update` changes request parameters in place, and `run_until_finished` carries the loop to its end.